# What happens before the first log entry: a sequence

The internal-investigation skill in the employment-legal plugin, published in Anthropic's claude-for-legal repository, sets several checks ahead of the investigation log.

**Workspace check.** Claude looks at `## Matter workspaces` in the practice-level CLAUDE.md. A setting of `✗`, which is the in-house default, means practice-level context applies. If workspaces are on but no matter is active, the user is asked to say `practice-level` or to run `/employment-legal:matter-workspace switch <slug>`.

**Matter loading.** With workspaces enabled, the active matter's `matter.md` supplies matter-specific context and overrides, and outputs go to `~/.claude/plugins/config/claude-for-legal/employment-legal/matters/<matter-slug>/`. Reading a different matter's files is forbidden unless `Cross-matter context` is `on`.

**Direction check.** Before the matter is opened, Claude must confirm whether the investigation is attorney-directed. An inquiry run by HR with legal in an advisory role, or one that counsel did not initiate to obtain legal advice, has a materially different privilege analysis, and the skill's default labels may mislead. The attorney hears about this before any log or file is created.

**Classification.** Intake asks for an investigation type so that the right sources checklist can be suggested:

- HR: harassment, discrimination, retaliation
- Financial misconduct: expense fraud, procurement irregularities, embezzlement
- Executive misconduct: COI, undisclosed relationships, governance failures
- Whistleblower: retaliation for protected activity
- Other, briefly described

**What the later work guards against.** The skill names two ways investigations fail. Sources that were never gathered leave coverage gaps, and evidence that was gathered but never connected leaves synthesis gaps. Once a matter is open, the skill tracks what is and isn't collected, sifts document dumps so the attorney is not buried, and keeps a structured log ready to become a privileged memo at any point.